**Upgrading the MCP connector: replace the header, don't append**

A team that moves to a newer version of the Model Context Protocol (MCP) connector, a beta Messages API feature, might add the new beta name and leave the old one, such as `mcp-client-2025-11-20`, in its list. The API answers that request with a 400 error if the added name is `mcp-client-2026-11-21`, which cannot be combined with a second `mcp-client` header. In the Python SDK's `client.beta.messages.create`, the corrected argument has one MCP entry:

```python
betas=["mcp-client-2026-11-21"]
```